An operations director at an insurance firm is drafting a budget proposal for automating paperwork. His CFO has asked for a real company's savings figure and wants to know whether accuracy suffered. Anthropic's case study on Newfront, an insurance platform that uses Claude, covers both points. Newfront automated the processing of loss run documents, complex documents that come in inconsistent PDF formats, with AI extracting structured data from them. According to the case study, processing these documents now costs 60% less, with higher accuracy rates. The director should cite the 60% as Newfront's result for document processing as reported in that case study, which gives no specific number for the accuracy gain.